A backend developer keeps typing the same reminders at the start of each coding session, so she puts them in a file: "Format code properly," "Test your changes," "Keep files organized." The results are still uneven.

She is using the right feature: CLAUDE.md, the markdown file of persistent instructions that Claude Code reads at the start of every session. The wording is what needs work. Claude Code treats CLAUDE.md as context, not as enforced configuration, so how an instruction is phrased affects how reliably it is followed. Each line should be concrete enough that someone could check whether it was obeyed. Her rewritten file reads:

```text
- Use 2-space indentation
- Run `npm test` before committing
- API handlers live in `src/api/handlers/`
```

Every entry now names a specific number, command or directory that can be verified, where the original lines left room for interpretation.